A policy writer at a media company wonders what automation will do with three very different sentences of hers: a minimum targeting age, a line about how old people look, and a demand that the advertiser hold a license.

The policy compiler in the Claude Cookbook guide "Content policy enforcement with Claude," where Claude turns prose clauses into JSON rules, tries three options in order. First comes an operator on an existing schema field, which suits the targeting line through `target_min_age`. If no field fits, it creates a derived judged field, a yes/no question answered during extraction, as with `depicted_person_apparent_under_25`. The last option is `uncompilable`, for clauses that need external data, such as a gaming-license registry lookup. Her licensing sentence would land in that list, surfaced in the compiled document rather than dropped. The guide's example policy is synthetic and is not compliance guidance.